**The "Inherited from your tenant" label in Claude for Government**

**Inherited from your tenant** is the label that the organization-level Config page in Claude for Government puts on connectors and plugins added by the tenant. It identifies items that came from the tenant level and were not added by the organization. An organization owner can see these connectors and plugins on the page but cannot change them from there.